A chess-coaching app wants to highlight the moments when its main agent asked for a second opinion, and to show the advice that came back. The developer searched the feed for a dedicated consultation event type and found none.

Advisor consultations in Claude Managed Agents (beta) emit the same thread events as other threads. What sets them apart is a reserved name, `anthropic.advisor`, and it appears in two fields:

- On thread lifecycle events, such as `session.thread_created`, it is the `agent_name`.
- On the event that delivers the advice, it is the `from_agent_name`.

The app reads the primary stream at `/v1/sessions/{session_id}/events/stream` and compares those two fields with `anthropic.advisor`. An advisor thread terminates when its consultation ends, so `session.thread_status_terminated` for that thread can be an ordinary finish. Advisor consultation threads are also exempt from the session's limit of 25 child threads.